**How to stream tool input in the Claude API Ruby SDK**

When a request gives Claude tools through the `tools:` parameter, the model can respond with a tool call. The arguments of that call are the tool input. During streaming, the Ruby SDK exposes the input in two forms: as fragments while the response is in progress, and as parsed data when it is finished.

**Step 1. Open a new stream.** Call `client.messages.stream` with your model, `max_tokens`, `messages` and `tools:`, and keep the result in `stream`. The steps below assume a new stream that nothing has read yet.

**Step 2. Iterate over events.** On such a stream, `stream.each` yields the raw events together with helper events. The helper event to look for is `Anthropic::Streaming::InputJsonEvent`, whose `partial_json` holds a fragment of the tool input.

```ruby
stream.each do |event|
  print(event.partial_json) if event.is_a?(Anthropic::Streaming::InputJsonEvent)
end
```

The `is_a?` check picks the input fragments out of the mixed sequence of events.

**Step 3. Read the parsed input.** Call `stream.accumulated_message`, which waits for the stream to end and returns the assembled message. Its `content` is a list of blocks, and the tool calls are the blocks whose `type` is the symbol `:tool_use`.

```ruby
stream.accumulated_message.content.each do |block|
  puts block.input if block.type == :tool_use
end
```

At this point `block.input` is already parsed, so there is no need to join the fragments from step 2 and parse them yourself. Use the fragments to show progress and the accumulated message to get the complete arguments.